# Search your repository before upgrading a Docker Compose stack

A text search finds several upgrade problems early. This audit suits a Docker Compose deployment of self-hosted Claude Managed Agents on 0.15.0 or earlier that is moving to 0.20.0. Run it wherever you keep scripts, settings, and agent definitions:

```bash
grep -rnE 'cma-onprem|inference\.attribution|CMA_INFERENCE__ATTRIBUTION|web_search|web_fetch' .
env | grep -E '^(ANTHROPIC_|COMPOSE_)' | cut -d= -f1
ls docker-compose*.yml
```

**Hits on `cma-onprem`.** Releases after 0.15.0 use `cma-server`. Update scripts, imports, and alerts that name a command or an SDK helper package. Review your own Compose files and mounted files too, because the new stack doesn't find them at the earlier paths.

**Hits on the attribution setting.** Delete `inference.attribution` or `CMA_INFERENCE__ATTRIBUTION`, since either one keeps the server from starting. Session, agent, and environment IDs accompany every model call to the Claude API on these releases.

**Hits on `web_search` or `web_fetch`.** These matter when you start from 0.14.0 or earlier, because web tools become off by default. Turn them on if agents use them. Otherwise, an agent that names either tool and leaves it on can't start sessions. Other agents lose the tools with no error.

**Variables in the shell.** Clear `ANTHROPIC_BASE_URL`, `ANTHROPIC_API_KEY`, and `ANTHROPIC_AUTH_TOKEN` with `unset` in the terminal that runs Compose commands. If you don't, Compose passes them to the server for its model calls.

**More than one Compose file.** List each file that the stack uses in `COMPOSE_FILE`, separated by colons, as in `export COMPOSE_FILE=docker-compose.yml:docker-compose.egress.yml`. The list includes `docker-compose.yml` and any `docker-compose.override.yml`. Export a custom project name as `COMPOSE_PROJECT_NAME`.